The working chronology is the default output of the chronology skill in the litigation-legal plugin of Anthropic's claude-for-legal repository. It is complete, tagged and annotated, and it serves as the reference document that counsel works from. The skill writes it to this path, where `[slug]` identifies the matter:

```
~/.claude/plugins/config/claude-for-legal/litigation-legal/matters/[slug]/chronology.md
```

Two other formats exist, a statement-of-facts chronology and a witness-specific chronology, and each is produced only on request.